Six people work at Hannah's bookkeeping firm, and all six use Claude through the company's subscription. With one colleague about to retire, Hannah is trying to work out which of the places on the account come with the plan and which count as extras.

A Claude Team plan includes five members by default. Anyone beyond those five occupies an additional seat, so Hannah's firm has the five included members plus one additional seat. The number matters when membership changes. Removing a member who occupied an additional seat beyond the included five brings a prorated credit for the current billing cycle. Five is also the ceiling after cancellation: an organization that has canceled its Team plan and has fewer than five members can still add members up to five until the billing cycle ends.